Web fetch support on Claude Platform extends to the Fable and Mythos families. The Fable IDs are `claude-fable-5-2`, `claude-fable-5-1` and `claude-fable-5`. The Mythos IDs are `claude-mythos-5-2`, `claude-mythos-5-1`, `claude-mythos-5` and `claude-mythos-preview`. Any of them can use the tool to retrieve webpages and PDF documents. For Claude Mythos Preview, availability of web fetch covers the Claude API and Microsoft Foundry.